**If my Claude Mythos 5.1 agent edits something it already sent, will I get a failed request or just lose reasoning?**

Either can happen. Claude Mythos 5.1 has preserved thinking, which means the Claude API checks each earlier `thinking` block against the conversation you send back. When earlier turns were rewritten between requests, there are two outcomes. With `drop_block`, the reasoning after the edit point is lost. With `error`, the request fails.

The way to see neither is to leave everything already sent unchanged and only append. Indirect changes count as edits too, so look at code that alters old content as a side effect. An application that changes nothing it has sent never notices the check.